**We already prepared our Salesforce org for the Claude Desktop beta. Can I skip that part and reuse our old key when migrating?**

You can't skip it. Moving off the beta (the `headless-360` MCP server) requires the full org preparation again, and it gives you a new Consumer Key. A Salesforce admin does three things:

1. Registers Claude Desktop in Salesforce's Headless Toolkit App as an agent that runs on each user's local machine, not on a provider's server, with **Redirect URL** `http://localhost:53280/callback`.
2. Copies the agent's **Consumer Key**; a local-machine agent doesn't need the consumer secret.
3. Activates the **Salesforce** MCP server.

Salesforce requires usage-based billing first in a production org, though not in a sandbox org. The new key becomes the client ID in Claude Desktop's MCP server entry.